**My client always sends the `compact-2026-09-04` header. Must I strip it to use message threads, and does on-demand compaction work there?**

The header can stay, but the feature behind it isn't available. Message threads (Messages API beta, header `message-threads-2026-08-12`) don't support compaction on demand, yet sending that feature's `compact-2026-09-04` beta header on a threaded request is allowed.

Two things trigger a 400 error when a request includes `thread`. One is setting the `compaction` parameter. The other is sending a `compaction` block that carries a `signature`. Compaction on demand is the only thing that adds a `signature` to such a block, so check for signed blocks before you send an existing conversation in a thread's create request.